`references/sweep.md` is the Phase 2 guide inside the `eval-audit-and-sweep` skill from Anthropic's "Picking the Right Model" workshop. It describes how to wrap any eval in a model x thinking x effort grid, where each cell is one combination of those settings. It also covers instrumenting pass rate, cost and latency per cell, and producing three comparison plots plus a one-sentence recommendation.